An energy company's developer is designing a database table that mirrors the teams in its Claude organization for a staff directory. Rather than guess column names, they need the exact shape of the data.

The Claude Enterprise Admin API returns it from `GET /v1/organizations/rbac_groups`, called with a key that has the `read:rbac_groups` scope:

```json
{
  "data": [
    {
      "type": "rbac_group",
      "id": "rbac_group_01UvWxYzAbCdEfGhIjKlMn",
      "name": "Engineering",
      "source_type": "direct",
      "role_ids": ["rbac_role_01CdEfGhIjKlMnOpQrStUv"],
      "created_at": "2026-03-18T10:01:42Z",
      "updated_at": "2026-05-02T08:55:09Z"
    }
  ],
  "has_more": false,
  "next_page": null
}
```

The top level holds `data`, `has_more` and `next_page`. Each entry in `data` is a group with `type` set to `"rbac_group"` and an `id` that starts with `rbac_group_`. It also carries `name`, `source_type`, `created_at` and `updated_at`. `role_ids` is a list of IDs that start with `rbac_role_`, so the table needs room for several values there.